**Q: Thinking is opt-in, isn't it? My Claude Haiku 4.5 requests leave the `thinking` field out, so I expect none after moving to Claude Sonnet 5.6.**

That expectation doesn't carry over. Thinking is always on for Claude Sonnet 5.6, including in requests that don't ask for it. It is the biggest change for Messages API code coming from Claude Haiku 4.5, and equally from Claude Sonnet 4.6, Claude Sonnet 4.5 or Claude Sonnet 4.

Omitting `thinking` is still valid. Claude Sonnet 5.6 accepts only adaptive thinking, where the model determines when and how much to think, and a request that turns thinking off returns a 400 `invalid_request_error`. The only request parameter that controls the amount is effort, for example `output_config={"effort": "medium"}` in the Python SDK.